**If forty plugins inherit a marketplace default and I flip that default, should my event consumer brace for forty messages?**

Expect one. Changing a plugin marketplace's default installation setting in Claude Enterprise records a single `marketplace_updated` event on the Compliance API Activity Feed and no per-plugin events.

The effect is still wide: the organization-wide value of every plugin that inherits the default changes. A consumer that listens only for `plugin_installation_preference_updated`, the event for setting or removing an installation setting, would miss all forty changes. Treat `marketplace_updated` as a cue to refresh what you store about that marketplace's plugins. The Plugins API reads who can use an organization-owned plugin here:

```
GET /v1/organizations/plugins/{plugin_id}/installation_settings
```